Someone who cannot see a product photo learns little about the image from alt text like "MERV 13 filter buy online best price." A line such as "White pleated furnace filter, front view, showing the 20x25x1 size printed on the cardboard frame" tells that person what the picture shows. Accessibility is the main purpose of alt text and search benefit ranks second, according to the catalog refresh in the `seo-ai-visibility` skill of Anthropic's Small Business plugin, which directs Claude to describe the image itself.